A small architecture practice has a Go service that will run an agent to tidy up project notes. Its developer wants to state one baseline permission rule for the agent's standard set of tools, and the team has chosen the policy called auto.

Claude Managed Agents, under `client.Beta` in the Go SDK, keeps that setting on the agent toolset, the tool bundle selected with `OfAgentToolset20260401` in an agent's `Tools` slice. The toolset's `DefaultConfig` field holds its default settings, and `PermissionPolicy` inside it is a union. Filling `OfAuto` with an empty `BetaManagedAgentsAutoPolicyParam` selects the auto policy:

```go
Tools: []anthropic.BetaAgentNewParamsToolUnion{{
    OfAgentToolset20260401: &anthropic.BetaManagedAgentsAgentToolset20260401Params{
        DefaultConfig: anthropic.BetaManagedAgentsAgentToolsetDefaultConfigParams{
            PermissionPolicy: anthropic.BetaManagedAgentsAgentToolsetDefaultConfigParamsPermissionPolicyUnion{
                OfAuto: &anthropic.BetaManagedAgentsAutoPolicyParam{},
            },
        },
    },
}},
```

He passes this `Tools` value in `anthropic.BetaAgentNewParams` when he calls `client.Beta.Agents.New`.